**Q: To keep requests small, I drop the oldest entries from my Claude conversation history. Anything to watch for at the cut point?**

A: Check which role ends up at the front. In a Claude Messages API request, the first item in `messages` must have the role `user`. A cut at an arbitrary position can leave an `assistant` reply in first place, which breaks that rule. In Python, continue trimming until a user message leads:

```python
recent = messages[-10:]
while recent and recent[0]["role"] != "user":
    recent.pop(0)
```

Pass `recent` as the `messages` argument of `client.messages.create(...)` in the Anthropic Python SDK. The remaining entries need not alternate strictly, since the API combines consecutive same-role messages into a single turn. Remember that the API is stateless unless you use a message thread, so the turns you removed are absent from that request.